A newly hired administrator at a shipping broker has inherited an organization with access groups nobody wrote down. She wants an inventory of them first, then a closer look at one whose ID turned up in an old Go script.

The Anthropic Go SDK reads RBAC (role-based access control) groups with two beta methods. For the inventory, `client.Beta.Organization.RBACGroups.List` sends GET /v1/organizations/rbac_groups with a query of type `anthropic.BetaOrganizationRBACGroupListParams` and returns a `*pagination.PageCursor[anthropic.BetaRBACGroup]`. For the single group, `client.Beta.Organization.RBACGroups.Get` sends GET /v1/organizations/rbac_groups/{rbac_group_id} and returns a `*anthropic.BetaRBACGroup`.

```go
// client: the SDK client; ctx: a context.Context
// query: anthropic.BetaOrganizationRBACGroupListParams
page, err := client.Beta.Organization.RBACGroups.List(ctx, query)

// rbacGroupID: string
group, err := client.Beta.Organization.RBACGroups.Get(ctx, rbacGroupID)
```

`Get` needs just the context and the group ID string. Both calls return an `error` as their second value.